Monte Carlo simulation in the `creating-financial-models` skill, a custom skill in Anthropic's claude-cookbooks repository, models uncertainty in key inputs by running thousands of scenarios with probability distributions. It requires three inputs: probability distributions for the uncertain variables, correlation assumptions between variables, and a number of iterations. The skill gives 1,000 to 10,000 as the typical iteration count.